# Incident review: a worker stopped in the middle of a Linked billing token refresh

**Context.** Our service uses Linked billing, part of Claude Platform OAuth (a beta whose behavior can change), where each linked customer has an OAuth access token that bills only that customer. We renew tokens with Anthropic's Python `refresh_connection()` sample.

**What happened.** A deploy stopped the worker just after it sent one customer's refresh token to `auth.claude.com`. From then on, each scheduled call for that customer raised `RefreshOnHoldError`, with a message naming the connection ID and `Reason: lost.`

**Why.** The sample writes a hold, a stored flag meaning the refresh token might have been used, ahead of any network traffic:

```python
held = replace(tokens, on_hold=True, hold_reason="lost")
save_tokens(connection_id, held)
```

The worker never reached the later write of new tokens, so the held record stayed in the secret store. `"lost"` is the reason written before every send. It becomes `"invalid_grant"` only when the first response's body has `"error": "invalid_grant"`.

**What did not help.** An engineer called `refresh_connection(connection_id, force=True)` and got the same error. Under the connection's lock, the function loads the tokens and tests `on_hold` first. Only afterward does it consider returning early (over 600 seconds left and `force` False), build the request, save the hold, POST and store the result. A held connection is therefore blocked even while its access token has time left.

**What we rejected.** We did not catch `RefreshOnHoldError` to try again. A replaced refresh token that arrives more than 30 seconds later ends the connection and revokes every token. The failures that leave the token usable look different: `httpx2.HTTPStatusError` for a refusal, and `httpx2.ConnectError` or `httpx2.ConnectTimeout` when the first request never connected.

**Resolution.** The answer could not be recovered, so we stopped refreshing that customer and linked them again.